Users of a music-mastering app pick a model from a dropdown. The developer needs to know which choices can keep chatting during a long export.

That ability is async tools on the Messages API, a stable feature in which a slow call is answered with `status: "running"` and finished later. These models support it:

```
claude-fable-5-2   claude-mythos-5-2  claude-fable-5-1
claude-mythos-5-1  claude-fable-5     claude-mythos-5
claude-opus-5-6    claude-opus-5-5    claude-opus-5
claude-opus-4-8    claude-sonnet-5-6  claude-sonnet-5-5
claude-sonnet-5    claude-haiku-5-5
```

The Claude API offers the feature on all fourteen, but the subset varies by platform. On Claude Platform on AWS, for example, no Claude Mythos model is listed. The dropdown should be filtered by the list for the platform in use.